The developer for an online cooking school needs to tell Zoom which language the instructor is speaking, so that her Windows app sets up automatic speech-to-text for it. In the Zoom Meeting SDK for Windows, `IClosedCaptionController::SetMeetingSpokenLanguage(int)` sets the meeting's spoken language. The argument is a numeric language ID, and 0 is English. For classes taught in another language, the Zoom plugin's example says to use `GetAvailableSpokenLanguageList()` to get all options. The example makes this call right after `StartLiveTranscription()`, and it prints an error if the returned `SDKError` is anything other than `SDKERR_SUCCESS`.

```cpp
// g_captionController is the IClosedCaptionController*
// Set spoken language (0 = English)
SDKError err = g_captionController->SetMeetingSpokenLanguage(0);
if (err != SDKERR_SUCCESS) {
    std::cerr << "Failed to set spoken language: " << err << std::endl;
}
```